**Starting model on a Claude apps gateway that lists or offers no Opus**

Developers begin on Sonnet if their Claude apps gateway has no Opus model on offer at all. Leaving Opus out of the administrator's model list is a different situation. In that case, upgrading the gateway can move Claude Code developers to newer versions, provided `gateway.yaml` has `auto_include_builtin_models` turned on. Upgrades alone don't bring in Opus 5.6 or Sonnet 5.6, and an administrator who wants either one must add it to the `models` block by hand.